Agent "graduation" is an idea that Joe Tustin, Cyera's Principal Technologist for Applied AI, put forward while discussing the company's use of Claude Cowork. He suggested that maybe such a process needs to take place, moving an agent from something one person uses to something the whole business can use without that person's help. In his words, "Graduation is an earned process that uses traditional software engineering gates to make sure agents last."